**An older colleague insists every document must be uploaded somewhere before Claude can cite it. True?**

No, uploading is one route of two. For citations in the Claude API, a document can travel directly in the message, as base64 data, as text or as a URL. Alternatively, you upload it through the Files API and reference it by `file_id`, which is the `id` that the upload returns. The options depend on the document type. Plain text goes either inline or by `file_id`. A PDF has three routes: base64-encoded data, a URL, or `file_id`. So a text snippet or a PDF can be cited from a single Messages API request with no upload step. Whichever route you take, set `"citations": {"enabled": true}` on the `document` block.